**Proxies, gateways and endpoint variables that break SSH resume**

A session resumed over SSH in Claude Desktop needs Amazon Bedrock's own address, and two host setups get in the way. One is an endpoint variable in the SSH user's environment (`AWS_ENDPOINT_URL`, `AWS_ENDPOINT_URL_BEDROCK`, or `AWS_ENDPOINT_URL_BEDROCK_RUNTIME`) whose value isn't an Amazon Bedrock endpoint; it should be unset. The other is a launcher directing Claude Code's requests to a proxy or gateway, which has to route resumed sessions to Bedrock's own address. Both fixes belong to the error `Resumed sessions need Amazon Bedrock's own address, which isn't set on the host.`